**`rendered.yaml` in a Claude Enterprise MCP tunnel change**

`rendered.yaml` holds the chart output that a `kubectl apply` install of a Claude Enterprise MCP tunnel deploys. After editing `values.yaml`, generate it from the directory containing that file, using the chart version and digest that you verified:

```bash
helm template mcp-tunnel \
  oci://us-docker.pkg.dev/anthropic-public-registry/charts/tunnel:<chart-version>@<chart-digest> \
  -n mcp-tunnel \
  -f values.yaml > rendered.yaml
```

Deploy the result with `kubectl apply -f rendered.yaml` or with Kustomize, then watch the rollout. Another install name replaces `mcp-tunnel` throughout.